# Before and After: Reconciling Invoices with the Claude API

An accounts application gives Claude two tools. One lists a month's invoices, and the other fetches the payment record for a single invoice. The user asks which invoices were underpaid.

## Before: standard tool use

Claude requests the invoice list, and the entire list lands in its context. It reasons, asks for the first payment record, receives that in context too, and moves on to the next. Every step is one round trip of call, result, reasoning and next call. Latency and tokens pile up along the chain, although the records for correctly paid invoices are never needed again.

## After: programmatic tool calling

Programmatic tool calling, one of the Claude API's server-side tools, lets Claude compose those calls into a single script. The sequence becomes:

1. The script starts in the code execution container.
2. It invokes the listing tool. The container pauses while the call executes.
3. The list is handed back to the running code.
4. A loop invokes the payment tool for each invoice, with the same pause each time, and a conditional compares the amount billed with the amount paid.
5. The short list of underpaid invoices is the script's final output, and that is all Claude receives.

## What changed

| | Standard tool use | Programmatic tool calling |
|---|---|---|
| Destination of each tool result | Claude's context | The running script |
| What handles intermediate data | Claude's reasoning between calls | Normal control flow in code |
| What Claude reads | Every result | Only the final output |

This task meets both conditions for choosing programmatic tool calling. It chains many calls, and its intermediate results are large enough to be worth filtering inside the container before anything enters the context window.